**Is one transcript per case enough when I run several reps?**

*To save clutter in `/claude-api hillclimb`, I was going to keep just the last repetition of each case.*

Keep them all. The eval hill-climbing layout stores one full transcript per rep (a repeated run of the same case) for every case, in each variant's `traces/` folder:

```
traces/<id>_rep<k>.json
```

Here `<id>` is the case id and `<k>` is the rep number. "Every case" covers both halves of the split, train and test. The restriction applies to reading, not saving: the analyzer that proposes each round's change is handed only the traces of train cases. That keeps the loop from tuning on the test cases that it is finally scored on.